**Q: Anthropic's triage results show sessions with changes after compaction costing less than sessions with no changes at all. So breaking the cache saves money?**

No, those groups aren't comparable. The $0.81 USD no-change sessions ran at default effort throughout, and two of them compacted a second time. The other sessions started at low effort, then switched to default effort and added one tool.

Compare only the three timings: $0.75 USD with the changes on the first request after compaction, $0.92 USD on the request that triggered compaction, and $0.95 USD mid-session. Accuracy stayed within run-to-run noise. These issue-triage sessions ran on an earlier Claude model that doesn't run the prefix check. On a model that does, add the tool in a message instead (a beta feature).